Farah maintains an analytics dashboard for a logistics firm. Scrolling stutters, the first load is slow, and her manager wants a short quality summary. She knows what she wants measured but not how to phrase the requests to Claude.

The marketplace listing for the Chrome DevTools plugin supplies example prompts for performance and network tasks. For the stutter, there is "Record a performance trace while I scroll the page and tell me what's slow". For the manager's summary, there is "Run a Lighthouse audit on this page and summarize the results". For the slow load, there is "List all network requests made when the dashboard loads". These correspond to the plugin's tools for performance traces, Lighthouse audits and network inspection, and Farah directs them at her application running in Chrome.